**`eligibility_list_file_retired`**

`eligibility_list_file_retired` is an error code from the Claude API's Download Eligibility List endpoint, returned with HTTP status 404 in `error.details.error_code`. It means that the file of the requested eligibility list version has been retired. The fix is to list the versions again and download the newest one. The endpoint is in beta and can be called only by platforms that Anthropic has approved for this.